**Q: Claude Code won't publish my artifact. The file lives on our team file server at a path starting with two backslashes. What's going on?**

The file's location is the cause. Claude Code 2.1.284 (September 28, 2026) changed artifact publishing to refuse files on a network share, which covers both a `\\host\share` path like yours and a `/net` automount. One exception was kept: the file is accepted if it sits on a mapped network drive that you added with `--add-dir`. Both parts of that exception count, so the share must be a mapped network drive and it must have been added through `--add-dir`. Set it up that way and publish the file from the mapped drive instead of the `\\host\share` path.